**The pre-migration audit for Claude Fable 5.2: what it covers**

The audit of carried-over material is step two of a move to Claude Fable 5.2. It covers six kinds of text:

- system prompts
- skills
- agent files
- memory files
- notes
- harness text

Practices found there that were designed for earlier models are either removed or tested. Examples include standing instructions to delegate, a token budget shown to the model in the prompt, instructions to think less, and hard style rules for writing.